Organization webhooks (a Claude API beta in which Anthropic sends events about your organization to a URL you register) must be turned on for your organization, or requests return a `404`. Availability follows the first of three cases that fits. An organization with HIPAA readiness enabled can't use the feature. Next, an organization that can use customer-managed encryption keys has it. Every other organization, including one that has only customer-owned storage, needs to contact its Anthropic account team to request access.